**The Slop Test and Its Four Fast Checks**

Anthropic's small-business plugin, published in the GitHub repository anthropics/knowledge-work-plugins, includes a skill called outreach-composer. One of that skill's reference files, `reference/slop_test.md`, is titled "The Slop Test." It instructs Claude to put every outreach draft through the test before the business owner sees it. The file collects the particular patterns that make copy read as machine-written, and it says owners spot all of them instantly because their own inboxes are full of them.

The test begins with four fast checks, each phrased as a question about the draft:

1. Would the owner say this sentence out loud?
2. Could this go to a different company with two words changed?
3. Does it open with a compliment about their business?
4. Is there a phrase here the owner has never used?

In the third question, "their business" means the business of the prospect, the person receiving the message.

The first check is a test of sound. Claude is told to read the sentence aloud in the owner's voice and to rewrite it if it sounds like a brochure. In the file's words, business email that nobody would ever say is "the most common tell there is," a tell being a sign that gives away machine writing.

The second check is a test of specificity. When swapping two words would make the message fit another company, the file classes it as a template with a merge field, meaning a blank that gets filled with each recipient's details, and says it is not personalization. The file adds that the prospect "has received forty of these this month."